Intuit QuickBooks, a plugin in Claude for categorizing transactions, reconciling accounts and managing bills in QuickBooks, is added in four steps. The user goes to Plugins, searches for QuickBooks, selects Intuit QuickBooks, and clicks Add. Anthropic gives this sequence in the Claude changelog as the way to start using the plugin.